Before asking questions about a 600,000-token archive of city council minutes, a civic news site chops the text into slices and stitches the answers back together. The slicing code dates from when the site ran on Claude Haiku 4.5 through Azure.

The limit being worked around is the context window, the number of tokens a model can handle in one request. On Microsoft Foundry, every available Claude model has a 1M-token context window, with two exceptions that have 200k tokens: Claude Haiku 4.5 and Claude Opus 4.5 (deprecated).

The archive exceeds the window of those two models but fits within the rest. The site can deploy a model such as Claude Haiku 5.5 (`claude-haiku-5-5`) or Claude Sonnet 5.6 (`claude-sonnet-5-6`) in Foundry, pass that deployment's name in the `model` parameter, and drop the slicing step.